One check belongs before each upload of a new version of a custom Agent Skill to the Claude API: compare the top-level `SKILL.md` file with the existing Skill. If the Skill is called `dcf-analysis`, the updated frontmatter has to say `dcf-analysis` too, since a new version is required to keep the Skill's existing name. You create versions when Skill files change, and the field that must carry over unaltered is `name`.